`re.sub` is called twice in `get_llm_text(pdf_file)`, the Python function that Anthropic's legal summarization example uses to prepare PDF text for Claude. Before either call, the text of each page is extracted with `pypdf` and joined with newlines. The first substitution removes page numbers, and the second collapses extra whitespace into single spaces.

```python
def get_llm_text(pdf_file):
    reader = pypdf.PdfReader(pdf_file)
    text = "\n".join([page.extract_text() for page in reader.pages])

    # Remove page numbers
    text = re.sub(r"\n\s*\d+\s*\n", "\n", text)

    # Remove extra whitespace
    text = re.sub(r"\s+", " ", text)

    return text
```